A home renovation estimator summarizes long client conversations in its own code and caps each summary at a few sentences. The results spend those sentences on the assistant's reasoning while paraphrasing away the homeowner's actual wishes, so work gets repeated.

Anthropic's instruction for client-side compaction (replacing history with an application-requested summary) on Claude Fable 5.1 sets different priorities. Its aim is that a fresh context window can continue without redoing work. It requires six items: problems, options considered, requests and decisions, current status, open items and exact details. On those it says:

```text
Be complete on these even at the cost of length; keep everything else concise.
```

The two voices also get unequal weight. What the user said, requested, shared or established stays close to their own words. The model's explanations and reasoning can shrink to what they concluded or produced, provided none of the six items is lost. The estimator's tight cap works against that completeness.